**Top-level fields in a Get User Profile response**

Get User Profile, the beta Claude API endpoint that fetches a user profile by ID, returns a `BetaUserProfile` object. In the documented example of a 200 response, that object has twelve top-level fields: `id`, `access_type`, `created_at`, `enforcement_actions`, `enforcement_status`, `external_user_details`, `metadata`, `name`, `policy_attestations`, `programs`, `type` and `updated_at`. In that example `name` is `"Example User"`, while `metadata` and `policy_attestations` are empty objects.